A tabletop game-master app moves between exploration and combat. At each switch it sends the Claude API a different list of tools, and the whole campaign history is processed uncached as soon as a fight begins.

Tools render first in the prompt, and prompt caching is a prefix match, so swapping them invalidates the entire cache. Modes should be built on a fixed tool set, in one of two ways. The app can give Claude a tool that records the mode transition, included in the list from the start. It can also pass the mode as message content after the history.

On a model and platform that support mid-conversation system messages, such as Claude Fable 5 with no beta header, the second option can follow the player's turn:

```json
{"role": "system", "content": "Combat mode is now active."}
```

Elsewhere, the mode goes in a user message as text.